**Comparing boards in the m5-onboard workflow**

The m5-onboard skill in the cwc-makers plugin flashes UIFlow 2.0 onto several M5Stack boards. Two of them mark its starting point and its present focus.

| | M5Stack Basic v2.6 | Cardputer-Adv |
|---|---|---|
| Role | The board the skill was developed against | The current default target |
| Chip | ESP32-D0WDQ6-V3, with 16 MB flash | ESP32-S3 |
| USB connection | CH9102 bridge | Native USB |

From the Basic v2.6, the skill was generalized to the rest of the Core family. Port detection handles both kinds of connection. When `--port` is left out, `detect.py` picks the most likely candidate: a native-USB ESP32-S3, which appears as `/dev/cu.usbmodem*` on macOS, `/dev/ttyACM*` on Linux or `COMx` on Windows, or else a CH9102/CP210x UART bridge on an older board. It ignores Bluetooth-serial ports and asks if it finds more than one candidate, and Claude is likewise told to ask which port to target when several devices are connected.

Firmware is selected with the `--variant` option of the orchestrator script `onboard.py`, which defaults to `--variant cardputer-adv`. The skill's rules depend on what the user says:

- **No model named:** Claude is to use the default.
- **Another board named, such as Core2, CoreS3, Basic or Fire:** Claude is to pass the matching `--variant` explicitly.
- **"Cardputer" without "Adv":** Claude is to ask which model the user has.

The last rule exists because the Cardputer and Cardputer-Adv look alike but are flashed differently. They share a form factor and an ESP32-S3 chip, yet they take different firmware images, and the wrong image boot-loops the device. Before UIFlow is flashed, `detect.py` cannot distinguish them, since both have the same native USB-JTAG VID and there is no pre-flash I2C probe.